**Q: My agent runs lots of web searches and page fetches through the Claude API, and the responses are stuffed with result blocks that Claude has already used. Can I leave those out?**

The `response_inclusion` parameter does this. It drops consumed result blocks from the API response and is meant for agentic workflows like yours. The parameter arrived on June 11, 2026 with two new tool versions: `web_search_20260318` for the web search tool and `web_fetch_20260318` for the web fetch tool. Since your agent both searches and fetches, move to both versions so that you can set `response_inclusion` on each tool. Neither version requires a beta header.